**The two capacity messages for MCP tunnels in claude.ai**

"Limit of 10 tunnels reached" and "Limit of 2 certificates reached" are the capacity messages that an Owner (Owner or Primary Owner) sees for Claude Enterprise MCP tunnels. To clear either one, free a slot together with the person who runs the tunnel stack. Each action carries a risk. Removing a tunnel archives it, permanently. Revoking a certificate authority (CA) makes requests fail immediately on any install that still uses it, until an Owner adds the CA again or you replace it.